**`sshHostAllowlist` and disconnected devices**

`sshHostAllowlist` controls which hosts Claude Desktop allows for SSH remote sessions, and removing a host usually ends the work running there. A device that has no connection to the host when it applies the new list is an exception. Claude Code on that host carries on, just as it would through any dropped connection. An administrator who needs certainty that the work has ended should stop its processes on the host itself.